A subsidiary's platform engineer reuses an older key to call the Compliance API on Claude Platform. The API is on for her organization, yet the request fails with a 400 of type `invalid_request_error`. The body's `error.details.error_code` is `api_key_not_restricted_to_organization`, and the message reads:

```text
The Compliance API is on for this organization and off for its parent organization, and this key is not restricted to this organization. Create a new key restricted to this organization.
```

The cause is timing. This error affects a linked Claude Console organization with Enterprise Frontier Safeguards when the key was made there before the Compliance API turned on for that organization alone. A key from that earlier period can reach every organization under the parent.

She should create a new Console Admin API key in her own organization and resend with it. The replacement key is restricted to that organization.